Adding and removing staff, setting policies, and seeing adoption across schools are tasks that fall to school or district administrators, who manage the accounts in Anthropic's K-12 offering for organizations. Single sign-on and role-based access control are examples from the Enterprise feature suite that schools and districts get if they qualify. The offering is Claude for Teachers for U.S. schools and districts.